A site that requires a client certificate may no longer load in Claude Desktop's built-in browser or preview panes after an update to v5.11492.0 (2026-11-12). In a breaking change, that version stopped sending client certificates to any site that device management had not listed. Listing the site makes it load again, and where a proxy requests a certificate for every site, the entry should be `*`. The setting that holds these entries is `builtinBrowserClientCertificateHosts`.